HubSpot Sales, a plugin for Claude, can import contacts and deals into HubSpot. It can also give the user a prioritised morning brief. These two abilities correspond to the workflows that the plugin's marketplace listing calls contact import and daily brief, and they are among the skills the plugin adds so that a HubSpot sales workflow can be run directly from Claude.